**Q: Before I add the Arcjet plugin to Claude, I'd like to know what's actually in it. Does it talk to an outside service?**

Yes. The Arcjet plugin in the Claude marketplace includes a connector named Arcjet, and that connector connects to api.arcjet.com. Alongside it, the plugin ships a set of skills and a component called security-analyst. The skills include `arcjet`, `integrate-arcjet-guard-agent-framework-go` and `integrate-arcjet-guard-claude-agent-sdk-py`, plus three deprecated ones: `add-ai-protection`, `add-guard-protection` and `add-request-protection`. The security-analyst component monitors traffic, investigates threats, manages remote rules and provides security recommendations using the Arcjet MCP server.